Crossword Puzzle Maker is a plugin in the Claude marketplace, made by Pagespool. With it added, a user asks Claude for a crossword and receives a sheet to print. The request can be built on one of three kinds of material: a topic, a list of words or a person. The result is meant for paper, so the output is a printable sheet.